**Pull request description: stop consulting the advisor after five calls**

*Summary.* Our Python agent uses the advisor tool (`advisor_20260301`, beta header `advisor-tool-2026-03-01`) on the Claude Messages API, where the executor model asks an advisor model for strategic guidance. Long conversations kept consulting without limit. This change adds a conversation-level budget of five calls, a number we chose ourselves.

*How it works.* A budget for a whole conversation is counted on the client. We track `advisor_calls`, and once it reaches the limit the advisor is left out of `tools`:

```python
ADVISOR_BUDGET = 5
advisor_tool = {
    "type": "advisor_20260301",
    "name": "advisor",
    "model": "claude-opus-5-6",
    "max_tokens": 2048,
}

def build_tools(other_tools, advisor_calls):
    if advisor_calls >= ADVISOR_BUDGET:
        return other_tools
    return other_tools + [advisor_tool]
```

*Left alone on purpose.* The message history is not filtered. Earlier `advisor_tool_result` blocks may remain after the tool is gone.

*Risk handled.* This agent sends earlier thinking blocks back, and dropping the tool in that situation can return a 400 error. A companion commit sets `prefix_mismatch_behavior` to `"drop_block"`, which avoids it. Merge both together.

*Caching.* The tool's `caching` option is meant only for conversations expected to make three or more advisor calls. Long refactoring sessions qualify and keep it enabled. Quick fixes, which we expect to consult once or twice, now run without it.

*Logging.* Each response now records `output_tokens` from every `advisor_message` entry in `usage.iterations`, so reviewers can see the size of each consult and its distance from the 2048 cap.